`stream=True` is an argument to `client.messages.create()` in the Claude API Python SDK. With it, the call returns a raw iterator of streaming events. This low-level form is the alternative to the recommended `messages.stream()` helper, and it fits code that needs only the raw events and wants lower memory use.

```python
for event in client.messages.create(
    model="claude-opus-5-6",
    max_tokens=64000,
    messages=[{"role": "user", "content": "Write a story"}],
    stream=True,
):
    print(event.type)
```

The loop prints the type of each event.